**`/model` with `-p` in Claude Code**

`/model` works in Claude Code's non-interactive mode, which is started with `-p`, on v2.1.205 or later. In that mode you pass a model argument, following the form `/model [model]`. The model you name is not saved as your default. This differs from an interactive session, where `/model` normally saves the chosen model as the default for new sessions.